**Does the server swap old thread turns for the summary?**

*Q: Since a Claude message thread lives server-side, I figure threshold compaction shrinks it in place and I carry on from the latest response ID. Right?*

That assumption doesn't hold. Message threads in the Claude Messages API are append-only, so a summary can never take the place of earlier turns. When threshold compaction (beta, the `compact_20260112` edit) reaches its trigger, the API returns a response with a `compaction` block, but it stores neither that response nor the messages of the request that caused it. A continue request from that response's `id` therefore returns a 404 error, and appending the response to the thread isn't possible either.

To go on, check that the block's `content` isn't `null`, then send a create request that starts a new thread from the summary.